Anthropic's Zero Trust for AI agents guide says that knowing what "normal" looks like for an agent serves two purposes. The first is access control: the baseline supplies a behavioral attribute for ABAC (attribute-based access control), so requests that fall outside established patterns can be flagged or restricted. The second is recovery. If a configuration change degrades performance or a malicious actor compromises the agentic service, a captured baseline allows the agent to be restored to a known good state rather than rebuilt from scratch.